The `agent:` keyword of `client.beta.sessions.create` tells a new Claude Managed Agents session (beta) which existing agent to run. In the Ruby SDK it can be a plain ID, as in `agent: agent.id`, or a typed hash with `type: "agent"`, an `id` and a `version`. The same call takes `environment_id:` and options such as `async_tools: {type: "enabled"}`, `resources:` and `vault_ids:`.

```ruby
session = client.beta.sessions.create(
  agent: agent.id,
  environment_id: environment.id,
  async_tools: {type: "enabled"}
)
```